A proxy on a Claude Enterprise MCP tunnel may be using a certificate authority (CA) that never shows up in the fingerprint command's output. Two signs matter during a leak check. An install that has connected at any time prints nothing, or something an Owner can't match under **Certificates**. Or a CA was lost, or its replacement failed or remains incomplete, while some proxy (one on an added host counts) might still serve the old server certificate. Either way, the engineer, helped by the Owner, adds the old fingerprint from the team's records to the list.